**Q: Do I invent my own ID for `tool_use_id`, or put the tool's name in it?**

Neither. In the Claude Messages API, `tool_use_id` is a copy of the `id` found on the `tool_use` block you are answering, and that copy ties the result to its call. Suppose the call arrived with the `id` `toolu_01A09q90qw90lq917835lq9` and your function produced "15 degrees". You would send:

```json
{
  "role": "user",
  "content": [
    {
      "type": "tool_result",
      "tool_use_id": "toolu_01A09q90qw90lq917835lq9",
      "content": "15 degrees"
    }
  ]
}
```

The `tool_result` block travels in a message whose role is `user`. If the response held several `tool_use` blocks, include a `tool_result` for each one, every result repeating the `id` of its own call.